**Worked example: checking a 2026 plan against Anthropic's priorities**

Suppose an engineering director drafts a 2026 plan for agentic coding, in which AI agents write code, and checks it against Anthropic's 2026 Agentic Coding Trends Report. The report lists four areas that demand immediate attention from organizations planning their 2026 priorities: mastering multi-agent coordination, scaling human-agent oversight, extending agentic coding beyond engineering, and embedding security architecture in agentic system design.

The hypothetical draft already covers the first and third areas. Three other lines in it conflict with the report.

**Draft line: "Security review happens after the agent system is built."** The report's fourth priority concerns timing. It asks that security architecture be part of agentic system design from the earliest stages. The director moves security into the initial design work.

**Draft line: "Engineers give every agent-written change the same attention."** The report's second priority is to scale oversight between humans and agents by means of AI-automated review systems, so that human attention is focused where it matters most. The director rewrites the line to adopt such a system.

**Draft line: "Success means no human involvement."** This runs against the report's conclusion. In the report's words, "the goal isn't to remove humans from the loop—it's to make human expertise count where it matters most," and it calls understanding this the key to success. The director replaces the target with one about where human expertise is applied.

After the three edits, the plan addresses all four areas that the report names.